**Q: The skill fired according to my eval report, yet the case scored worse with my plugin than without it. Should I rewrite the skill?**

Check the judge first. In Claude Code's `claude plugin eval`, `Δ` is the score with the plugin loaded minus the score without it. When a case's `tool_used: Skill` grader passes, showing the skill was invoked, but `Δ` is negative, suspect the judge model before the plugin. A small judge model can mark a correct answer wrong because it's formatted differently from what the rubric describes, and the default judge is the model Claude Code uses for background tasks. Re-run with Sonnet as the judge:

```bash
claude plugin eval . --judge-model sonnet
```

Also tighten the rubric so that formatting doesn't decide the verdict.